`/v1/files` is the collection path of the Claude Platform Files API, which Claude Managed Agents uses for session inputs and outputs. The HTTP method decides what the path does. `POST` uploads a file, and `GET` lists files. The list can be narrowed with the optional `scope_id` query parameter, which limits it to the files that one session wrote to `/mnt/session/outputs/`. The TypeScript SDK has one beta method for each operation:

```ts
// POST /v1/files
await client.beta.files.upload({ file });

// GET /v1/files?scope_id=...
await client.beta.files.list({ scope_id, betas: ["managed-agents-2026-04-01"] });
```